**The outside-range listener test for the Agent Proxy**

This `curl` test confirms that the listener of Claude Code's self-hosted Agent Proxy (public beta) is closed to machines outside the self-hosted runners' address range. Run it from a machine in the proxy's private network but outside that range, connecting by IP address:

```bash
curl --noproxy '*' -sS --connect-timeout 5 https://<proxy-ip>:8443
```

The expected result is a failure with curl error `(28)` or `(7)`. A certificate error, `(60)`, means that the connection got through. Repeat the test for the VM's IPv6 address, written in brackets.